Aiko, an IT administrator at a game studio, is about to change the organization's Claude Code setup from a script. She wants a snapshot taken first, and she has been hunting for an ID to pass to the read call.

No ID is needed. In the Anthropic Python SDK's beta organization API, `client.beta.organization.claude_code.managed_settings.configuration.retrieve()` takes no arguments. It reads the Claude Code managed settings configuration with GET /v1/organizations/claude_code/managed_settings/configuration. To change it, Aiko calls `client.beta.organization.claude_code.managed_settings.configuration.update(**params)`, which sends POST to the identical path.

```python
def change_configuration(client, **params):
    config = client.beta.organization.claude_code.managed_settings.configuration
    snapshot = config.retrieve()
    updated = config.update(**params)
    return snapshot, updated
```

The read and the write both return `BetaClaudeCodeManagedSettingsConfiguration`, so her snapshot and the updated result are objects of one type.